**Decision guide: choosing the right control for Claude Desktop**

Administrators on Team or Enterprise plans have several ways to govern Claude Code in the Claude Desktop app. The managed settings that reach a session vary with where it runs, so start from the goal and the kind of session.

| Goal | Control | Caveat |
| - | - | - |
| Limit which models are usable | A model restriction such as `availableModels` | Desktop's Claude Code sessions enforce it just as the terminal CLI does |
| Choose a provider or the session's model, or set `CLAUDE_CODE_DISABLE_FEATURE_FLAGS` | Not the `env` key in managed settings | `env` can't do these in local, SSH, WSL, or Cowork sessions |
| Block a claude.ai connector's tools in local and SSH sessions | The organization's connector tool controls | Which settings govern connectors depends on the kind of session |
| Restrict the built-in browser in chat and Cowork | `browserExternalPageTools` or `disableBrowserExternalNavigation` | The same keys restrict the Code tab's Browser pane |

Cowork, the Desktop feature for longer agentic work, needs extra thought because two readers are involved.

**Claude Code inside Cowork.** For a Cowork session on the user's machine, deploy policy to that machine. Signing in with a Team or Enterprise account doesn't make Claude Code fetch admin-console settings there. The deployed policy is read unless the Claude Desktop configuration sets `requireCoworkFullVmSandbox`. Neither source reaches Claude Code in remote Cowork sessions.

**Desktop itself.** The two browser keys take a separate path. Desktop reads them independently of Claude Code, either from the admin console or from the machine's Claude Code MDM policy or managed settings file. They therefore cover chat as well as local, full VM sandbox, and remote Cowork sessions.